Five requests about Claude Code landed on the desk of an engineering director at a fitness-wearable maker in a single month. Team leads asked about output, a senior engineer about rejected edits, finance about spending, the executives for a report, and the firmware group for evidence that it should adopt the tool too.

The Claude Code Analytics Admin API serves all five, since its purpose is to help an organization monitor, analyze and optimize Claude Code adoption:

- **Developer productivity analysis:** sessions, lines added and removed, commits and pull requests
- **Tool usage metrics:** acceptance and rejection rates per tool
- **Cost analysis:** estimated costs and token usage by Claude model
- **Custom reporting:** exported data for executive dashboards and management reports
- **Usage justification:** metrics to justify and expand adoption internally

The endpoint is `/v1/organizations/usage_report/claude_code` on the Claude API, and Admin API credentials are required.